# How to add QuickDesign to claude.ai as a custom connector

QuickDesign, the AI image, video and ad-research service, runs a remote MCP (Model Context Protocol) server that claude.ai can use through a custom connector. The connector is added once, and the QuickDesign CLI does not have to be installed. These steps follow the MCP reference of the quickdesign skill in the anthropics/claude-plugins-community repository.

1. Open claude.ai, click your profile at the bottom left, and go to **Settings**, then **Connectors**.
2. Click **Add custom connector**.
3. Paste the server URL:

   ```
   https://app.quickdesign.io/api/mcp
   ```

4. Leave authentication on **OAuth**, the default. The server uses an OAuth 2.1 flow, and the connector discovers it automatically through the `/.well-known/oauth-authorization-server` endpoint that QuickDesign serves.
5. Click **Add**. claude.ai opens a popup to `my.quickdesign.io/mcp/authorize`, which shows the OAuth consent screen.
6. If you are not already logged in, sign in with your normal QuickDesign email and password, or with a magic link.
7. Click **Allow**. claude.ai obtains a token in the background, and the connector goes green.
8. Start a new chat. The `quickdesign_*` tools are available from any new chat.

## If the flow breaks partway

The reference gives two remedies. Try once in an Incognito or private window, because browser extensions sometimes block third-party cookies. Also clear the connector entry in claude.ai and add it again, because a half-finished setup can leave a stale token behind.